**Q: I'm writing error handling for a Claude Platform workspace that uses our own encryption key. Which key errors can come back, and which should I retry?**

Three errors relate to customer-managed encryption keys (CMEK) after setup:

| Error | Status | Meaning |
| --- | --- | --- |
| `cmek_key_disabled` | 400 | Your key management service refused Anthropic's call. |
| `cmek_key_network_blocked` | 400 | Network access controls blocked the request. |
| `cmek_key_unreachable` | 503 | Anthropic couldn't reach the key. |

Retry the 503. The two 400 errors need someone to fix the cause: the key's state, Anthropic's access or the key policy for `cmek_key_disabled`, and the key management service's network rules for `cmek_key_network_blocked`.